**The two-hour ceiling on Zoom OBF tokens**

7200 seconds, or 2 hours, is the maximum TTL that the Zoom plugin's Meeting SDK Bot (Linux) guide gives for an OBF token, the credential with which a bot joins on behalf of a user. Requesting a longer-lived token within that limit is one remedy for expiry during a meeting. The others are tracking the `expire_in` value from the API response and obtaining a new token inside the bot's `attemptRejoin()` method ahead of the rejoin. An expired token shows up as a reconnection failure reading "invalid token".